**Q: What does a sales-side review check first in the commercial-legal plugin?**

It checks the deal-breaker that you named. The commercial-legal plugin, from Anthropic's claude-for-legal GitHub repository, keeps your contract positions in a practice profile written by its cold-start interview. The sales-side playbook in that profile, which applies when your company is the vendor, ends with a heading called "The one thing". The template describes what belongs there: "The deal-breaker they named for sales-side deals. This is the first thing every sales-side review checks."

No term is filled in ahead of time, since the entry comes from your own answer in the interview. Although the heading appears last in the playbook, after limitation of liability, indemnification, data protection, term and termination, and governing law and venue, it comes first in a review.